A legal operations manager is training new paralegals and wants to tell them what to expect, and in what order, when a rapid write-up of an emergency lands on their desk. His team uses Anthropic's legal plugin, whose `/brief` skill has an incident mode, `/brief incident [topic]`, for situations such as data breaches, litigation threats, regulatory inquiries and IP disputes. Its template has nine sections in a set order:

1. Situation Summary
2. Timeline
3. Immediate Legal Considerations
4. Relevant Agreements
5. Internal Response
6. Key Contacts
7. Recommended Immediate Actions
8. Information Gaps
9. Sources Checked

The brief therefore begins with what is known about the incident and finishes with what was searched and what was not available. He can tell the paralegals that the recommended actions come seventh, after the contacts and before the gaps.